# Design note: reused host names and Claude Desktop `sshHostCommands`

**Context.** A provisioning tool is connected to Claude Desktop through an `sshHostCommands` entry, so that users can create a remote machine and run Claude Code on it over SSH. Some tools recycle names: a machine is deleted, and its host name is later assigned to a new machine. Two risks follow.

**Risk 1: a silent switch of machines.** SSH host key checking is what notices that a familiar name now leads somewhere else. When `StrictHostKeyChecking` is `no` or `accept-new` and nothing records the key, a user can connect to a different machine under the reused name and see no warning.

*Decision:* host key checking stays on for every host that the command makes, and a `known_hosts` file is kept for those hosts.

**Risk 2: unattended delivery.** Desktop can connect to a command-made machine on its own, with no one at the keyboard. A message sent while the old host was unreachable can end up on the new machine that inherited the name.

*Decision:* the tool deletes a machine only after its users have stopped using it in Desktop. For each user, that means four actions in order:

- archiving all sessions whose details panel shows the host, and leaving them archived
- if the machine is the newest one the entry created, creating another machine or removing the `sshHostCommands` entry (through the administrator, if one deployed it)
- deleting any remaining SSH connection to it in Desktop, or removing that connection's `sshConfigs` settings entry
- quitting and reopening Desktop, which closes the open connection

Deletion itself remains the tool's job, because Desktop doesn't stop or delete machines.